A contrast ratio of 4.5:1 is the minimum for body text under the sample brand rules of Acme Corporation, a fictional company, and the minimum drops to 3:1 for large text. On white backgrounds those rules call for Acme Navy (#003366) text, and on blue backgrounds they call for white (#FFFFFF) text. The figures appear under Color Contrast in the accessibility standards of REFERENCE.md, a file in the applying-brand-guidelines custom skill in Anthropic's claude-cookbooks repository.